Checking that a newly built PowerPoint template skill actually works is done by producing a sample presentation with it. That sample is not discarded afterward; it is kept next to the skill so it can serve as a reference. Claude receives this instruction in the sixth step of the seven-step workflow of Anthropic's ppt-template-creator skill, in the anthropics/financial-services repository, under the heading "Create Example Output".